**First time building a scheduled agent! To test it, should I temporarily set the cron expression to a minute from now?**

There's a simpler way. Scheduled deployments in Claude Managed Agents (beta) have a `run` endpoint that executes the deployment outside its schedule, which lets you test it before committing to the schedule. With the Python SDK:

```python
run = client.beta.deployments.run(deployment.id)
```

The call creates a session immediately and writes a deployment run, the record of that attempt, with `trigger_context.type: "manual"`. Cron-triggered runs carry `"schedule"` in that field, so your tests are easy to tell apart in the run history. Manual runs are allowed even while the deployment is paused.